**`client.organization().plugins().versions()` in the Anthropic Rust SDK**

`client.organization().plugins().versions()` is the Anthropic Rust SDK resource for the versions of an organization plugin. Its `create` and `retrieve` methods each return one `PluginVersion` when awaited, while `list` returns a page of them. No update method and no delete method exist on this resource.

| Method | Endpoint | Returns |
| --- | --- | --- |
| `create(VersionCreateParams)` | `POST /v1/organizations/plugins/{plugin_id}/versions` | `PluginVersion` |
| `retrieve(VersionRetrieveParams)` | `GET /v1/organizations/plugins/{plugin_id}/versions/{version}` | `PluginVersion` |
| `list(VersionListParams)` | `GET /v1/organizations/plugins/{plugin_id}/versions` | `Page<PluginVersion>` |